After a Claude Code agent proxy credential has its secret replaced, an auditor may want the old and new identifiers and the number of references that moved. The Compliance API feed (`GET /v1/compliance/activities`) puts the old identifier in `previous_credential_id` and the new one in `credential_id`. Agent proxy rules that switched to the replacement are counted in `rules_repointed`, and agent proxy destinations that switched are counted in `destinations_repointed`; both are numbers. All four fields belong to the `ccr_agent_proxy_credential_rotated` activity.